`enforcement_actions` describes the present state of a Claude Platform user profile. It contains open restrictions and bans only, is empty when none exist, and loses an entry as soon as that action ends. Store what you read if you want a history. Its companion, `enforcement_status`, reduces the open actions to a single value. Create, retrieve, update and list responses all include both fields, but on Claude Platform on AWS they don't always report actions.